One prompt followed by one answer is only the first pass in fluent work with AI. After the model replies to a request, the person sorts out what is useful in the reply and then states the request a second time in sharper terms. This cycle of describing, receiving a response, judging it and describing again is what the Claude Academy course AI Fluency for Small Businesses calls the Description-Discernment loop.